Managing an organization's API keys from code does not give that code the keys themselves. On Claude Platform, an admin's automation can list keys or look up a single one, and what comes back for each secret is only a partly hidden hint. The endpoints that do this work belong to the Admin API, which is the interface for managing an organization. List API Keys and Retrieve API Key are two of them, intended for organization admins.